# How to rebuild the create request when you stay on a fallback model

A coding assistant on the Claude API runs on a message thread, the beta Messages API feature (header `message-threads-2026-08-12`) that stores a conversation so later requests send only new messages. It also sends server-side `fallbacks`. A fallback model has just written a reply, and the team wants that model to finish the conversation. One thread holds one model, so this takes a new thread, assembled as follows.

1. **Read the model name.** Look in the response's `usage.iterations` for the `fallback_message` entry, and set `model` to the model it names.
2. **Remove `fallbacks`.** The new thread is started without that field.
3. **Collect the conversation from your own copy.** Send full `messages`, `system` and `tools` with `"thread": {"type": "create"}`.
4. **Clean up message breakpoints.** If you placed `cache_control` on message blocks yourself, strip it from the earlier messages and keep a single one on the last block.
5. **Count what remains.** The limit for a request with `thread` is 4 breakpoints, and a fifth returns a 400 `thread_unsupported_request`. A top-level `cache_control` is one of the 4.
6. **Leave room for later turns.** Breakpoints on the create request's `system` and `tools` count again on each continue request, even though a continue request doesn't send those fields. With one on `system`, one on `tools` and a top-level one, three of the four are taken on every turn.

Settle the placement before sending. Once a breakpoint has been sent on a thread, it can be neither moved nor removed.